Reporting ad results to a client, a boss or the owner is the need behind requests like "weekly report" and "how did we do". A written recap for a weekly, monthly or any-period window, spanning Google Ads, Microsoft, Meta, LinkedIn and GA4 exports, is what the Claude marketplace listing says the ads-results-recap skill produces. It comes with Google Ads and Meta Ads Skills, the plugin by PaidSync.ai.